An "unknown" in place of a phase, an approval or a verdict means that the value could not be read from the files, and no guess was substituted. Verdicts come out of `VERIFICATION.json` exactly as its script recorded them, while phases and approval are matched by pattern in the brief. No model is called at any point in this reading, which is how the early-access live progress pane of the Code Modernization plugin works.